Progressive disclosure is the practice that every skill in plugin-dev, Anthropic's toolkit for developing Claude Code plugins, follows. The plugin's README describes it as four kinds of material: lean core documentation, detailed references, working examples and utility scripts. The hook-development skill shows the pattern, with a core SKILL.md of 1,619 words alongside three reference docs, three example hook scripts and three utility scripts.